More than 90 days before expiry is the deadline for moving a Claude Enterprise MCP tunnel to a new certificate authority (CA) when you provided the CA and its key yourself. In the other deployments, the work has to be done before the CA's expiry date. Missing the expiry date breaks traffic, because an expired CA makes tunnel requests fail and nothing in the tunnel stack renews the CA for you.